Ten agent sessions running at the same moment mean ten `claude` CLI subprocesses, ten process trees and ten transcript files. With default settings, all ten also share one working directory, the one inherited from the application that launched them. This one-subprocess-per-concurrent-session arrangement is the subprocess model of the Claude Agent SDK, and it holds for any number N of concurrent sessions.